**What does a single `BetaAnalyticsArtifactActivity` object stand for? One artifact?**

It stands for a bucket, not an individual artifact. In the Claude API's beta organization Analytics reference, `BetaAnalyticsArtifactActivity` describes artifact-creation activity for one (`artifact_type`, `is_shared`) bucket on a given day. Three things identify what the object covers: the artifact's type, whether the artifacts are shared or private, and the day. Shared `text/html` artifacts on a particular date, for example, fall in one bucket, while private `text/html` artifacts on that same date fall in a different one. The activity measured is the creation of artifacts.